**A response left out of `messages`**

A left-out response is a Claude response that the application doesn't add to `messages`, for example because it is empty or because `max_tokens` cut it off in the middle of a tool call. With async tools on the Claude Messages API, where slow calls get their results later, this changes where a new result goes. The last `user` message sent is still the end of `messages`, so the result goes in that same message. Since a message can contain only one result for each call, the right step depends on what the message already has for that call.